A product designer runs a weekly sketching session and wants a script that puts a blank drawing canvas in her team's Confluence space before each meeting, then reads back what people drew. The Confluence API reference in the confluence plugin of Anthropic's claude-tag-plugins repository covers the first half. Confluence Cloud creates a whiteboard with `POST /api/v2/whiteboards`:

```
POST /api/v2/whiteboards
{"spaceId":"123","title":"Weekly sketches","parentId":"12345"}
```

She can fetch or delete it with `GET` or `DELETE` on `/api/v2/whiteboards/{id}`. The sub-paths `/direct-children`, `/descendants` and `/ancestors` show where the board sits in the content tree, and `/operations` shows permissions.

The second half is not possible. According to the reference, whiteboard content isn't readable via REST, so these endpoints have no `body-format` parameter, the option that page requests use to pick a body representation. Her script can create, locate and delete boards, but it cannot retrieve the drawings on them.